**Q: I assumed tool definitions were just configuration and only messages used up Claude's context. My agent has a lot of tools. Does the list matter?**

It does. In the Claude API, everything in a request counts toward the context window, and tool definitions are included along with the system prompt and the messages. A long list of tools therefore takes space that conversation history and Claude's output could otherwise use, starting with the first turn's input.

To cut that consumption, you can defer tool definitions with the tool search tool. You can also see what a request will consume before sending it by using the token counting API, and each response reports actual consumption in its `usage` field.